ProGuard/R8 is not fully supported with the Zoom SDK, according to the SDK Size Optimization guide in the Zoom plugin for Claude. The guide places it among the size-reduction approaches that do not work and attaches a warning: ProGuard/R8 causes crashes with the Zoom SDK even when Zoom's provided rules are used. Users report runtime crashes, and the guide says that developers who enable it do so at their own risk.